The estate-and-tax-brief skill of Anthropic's Claude for Financial Advisors plugin forbids fabrication in five areas. Claude is told never to invent what an estate plan says, whether a document is signed, what an account's actual titling or beneficiary is, what a prior year's return reported, or what happened in a prior meeting. Where data is missing, the brief marks it "— pending [connector/documents]" and does not guess.